# Lecture notes: one message, many events

Topic: how a Python program follows a task in Claude Managed Agents, a beta feature. Assume `client = Anthropic()`, plus an `agent` (model, system prompt, tools) and an `environment` (the sandbox definition) created earlier.

**Point 1: a session joins two IDs.** A session is the running instance of the agent. Note the asymmetry in the keyword names, `agent` and `environment_id`. The resulting `session.id` addresses both event calls.

**Point 2: listen before speaking.** The stream opens first, the message goes out second, and reading comes last.

```python
session = client.beta.sessions.create(
    agent=agent.id,
    environment_id=environment.id,
    title="Quickstart session",
)

with client.beta.sessions.events.stream(session.id) as stream:
    client.beta.sessions.events.send(
        session.id,
        events=[{
            "type": "user.message",
            "content": [{
                "type": "text",
                "text": "Create a Python script that generates the first 20 Fibonacci numbers and saves them to fibonacci.txt",
            }],
        }],
    )
    for event in stream:
        match event.type:
            case "agent.message":
                for block in event.content:
                    if block.type == "text":
                        print(block.text, end="")
            case "agent.tool_use":
                print(f"\n[Using tool: {event.name}]")
            case "session.status_idle":
                print("\n\nAgent finished.")
                break
```

**Point 3: three event types carry the story.** An `agent.message` holds content blocks, and the loop prints those of type `text`. An `agent.tool_use` reports which tool the agent called in `event.name`. A `session.status_idle` signals that the agent has nothing more to do, so the loop exits.

**Point 4: a single request produces several steps.** With the quickstart's `claude-opus-5-6` coding agent, this one message leads to a script being written, run in the sandbox and checked against its output file. The sample output alternates prose with tool uses of `write`, `bash` and `bash` again, and reports that `fibonacci.txt` contains 0 through 4181. A real run looks similar rather than identical.